A landscaping company's tool servers all live in `10.0.12.0/24`, while build machines and databases occupy other private addresses. The engineer linking Claude to those tools doesn't want a crafted request to make the relay contact anything else on the network.

The Helm chart for a Claude Enterprise MCP tunnel has a setting for this. In `values.yaml`, an `upstream` key placed next to `routes`, under `gateway.config`, takes an `allowed_ips` list that limits which addresses the stack's proxy can reach:

```yaml
gateway:
  config:
    routes:
      search: http://10.0.12.7:9000
    upstream:
      allowed_ips:
        - 10.0.12.0/24
```

The list replaces the default private ranges instead of adding to them, so it has to cover every routed server. As protection against server-side request forgery, choose the narrowest IPv4 ranges that do so; with only this one server, `10.0.12.7/32` is tighter.